`user.interrupt` is the Claude Managed Agents event (beta, Claude API) that pauses agent execution and returns control to the user. It is sent through `POST /v1/sessions/{session_id}/events`. Its optional `session_thread_id` sets the scope: when present, only the named thread is interrupted. When absent, the interrupt reaches every non-archived thread in a multiagent session, or the primary thread alone in a single-agent session.

```json
{
  "events": [
    { "type": "user.interrupt" }
  ]
}
```